Shell commands from a brewery's batch-tracking agent can't run on a new Linux host, although `which bash` prints `/usr/local/bin/bash` and the developer can open a Bash prompt without trouble.

The location is the problem. Every worker for a `self_hosted` environment in Claude Managed Agents (beta), whether it is the `ant` CLI worker or an SDK worker, needs a Linux or macOS host with `/bin/bash` at that exact path. The worker's `bash` tool runs that file directly and doesn't consult `PATH`, so reordering `PATH` changes nothing.

The check to run on the host is:

```bash
ls -l /bin/bash
```

The brewery needs Bash present there before starting the worker. If it later moves to a Mac, the same rule means that the tool runs the system Bash 3.2.